`--add-dir` adds a directory to a Claude Code session, and a directory outside the project can bring skills in its own `.claude/skills/` folder. On v2.1.309 or later, if one of those skill directory names clashes with an enterprise, personal or project skill, or with a skill in a directory added earlier, the command becomes the added directory's folder name followed by the skill directory name. With `--add-dir ../cli`, a clashing `../cli/.claude/skills/verify/SKILL.md` is invoked as `/cli:verify`.